**More actions**, shown as three dots for a workspace in the Claude Console, leads to two commands with very different consequences. **Edit details** updates the workspace's name or color. **Archive workspace** can't be undone, and it archives every Developer API key created for the workspace. The organization's default workspace is protected: renaming, archiving, and deleting it are all impossible.